A vendor of radiology scheduling software uses Claude to read referral letters that name patients. The code calls `api.anthropic.com` today, but new customers want deployments on AWS and on Google Cloud, and the developer wonders whether the health-data coverage travels.

HIPAA readiness, Anthropic's arrangement for protected health information (PHI), reaches all three, with a feature limit in each case. On the Claude API it applies to features listed as eligible in the feature eligibility table. On Claude Platform on AWS and on Claude Models on Google Cloud (Anthropic managed), it applies to the eligible features that the particular platform supports, and each has its own requirements and setup. The developer should confirm that every feature is both eligible and supported on the target platform. Amazon Bedrock and Claude Models on Google Cloud (Google managed) are partner-operated and not covered.